Contractors come and go at a tabletop-miniatures shop, and the owner worries about two things. A helper might point the shop assistant's Claude traces somewhere new without telling her, or the export might break unnoticed. She has been sketching a script that compares the settings every hour.

Email notifications for OpenTelemetry destinations cover both worries. A destination is the setting that tells the Claude API which OTLP endpoint receives its spans and how to authenticate. An organization's admins can get an email in these cases:

* Someone adds a destination.
* Someone changes where a destination sends data, or what it sends.
* A destination's deliveries keep failing.
* The API disables a destination, which happens after a `3xx` redirect or 24 hours in which all deliveries fail.

The last case is urgent, because spans for a disabled destination are dropped and never sent later.